**Getting HTTP 429 `rate_limit_error` from the Claude API with no `retry-after` header, and the SDK's retries all fail. Why?**

That combination matches an organization that has reached its usage tier's monthly spend cap. While usage is paused for that reason, requests return HTTP 429 with the error type `rate_limit_error`. The type is the same one an ordinary rate limit uses, which makes the two easy to confuse, but the spend cap response carries no `retry-after` header. Retrying doesn't help: your own retries and the SDK's automatic ones fail until access resumes. That happens at 00:00 UTC on the first day of the next month, or earlier if the organization moves to a higher tier.